Suppose a marketing group and an engineering group each get their own workspace within one Google Cloud project, and each uploads its own Skills for Claude. Every Skill belongs to a single workspace, yet an IAM role held by someone in either group applies across both workspaces. The split therefore does not control who can read, use or manage the Skills. Moving the groups into different Google Cloud projects does. This is how sharing scope works for Agent Skills on Claude Models on Google Cloud (Anthropic managed).